A systems administrator at a university lab, Rafael, points a Claude API request at a storage bucket in the lab's Google Cloud account. The lab has owned the project for years, yet the request is rejected as if Anthropic's API did not recognize the lab as its owner.

The response carries HTTP status 400 and the error code `gcp_project_not_verified`. The Claude API beta reference explains that the organization has not proved that it owns the Google Cloud project that holds the key or bucket. Owning the project is not enough on its own, because the code concerns whether ownership has been proved. It applies to a key as well as to a bucket.

Rafael can see which value caused the refusal because the message names the field. The `details` field is a `BetaGCPProjectNotVerifiedErrorDetails` object containing `error_code: "gcp_project_not_verified"`.